**A colleague told me `unrestricted` networking in Claude Managed Agents means the container can reach literally anything. True?**

Not quite. An environment is the template that a session's container is created from, and its `networking` block offers two policy types. `unrestricted` gives full egress, meaning outbound traffic, with one exception: a general safety blocklist still applies.

The other type, `limited`, starts from the opposite end. It denies outbound access by default, and you opt in through three fields: `allowed_hosts` for specific hosts, `allow_package_managers` for registries such as PyPI and npm, and `allow_mcp_servers` for the MCP server endpoints configured on the agent. The `networking` block governs cloud environments in the Managed Agents beta; in self-hosted environments it does not apply, because you control egress there.